Telling a genuine ID token from a fake one is possible in the Sign in with Claude beta because Anthropic signs each token, and an app can verify that signature through a library, a service, or its own code. A token that passes has been shown to come from Anthropic. The app still has a second job at that point, which is checking the claims that the ID token carries.